`IZoomVideoSDKVideoSender::sendVideoFrame` exists in two overloads in the Zoom Video SDK for Windows. One accepts a single `frameBuffer`, and the alternative accepts `yBuffer`, `uBuffer` and `vBuffer` as separate planes. The trailing arguments are the same in both: `width`, `height`, `frameLength` and `rotation`. Each overload returns a `ZoomVideoSDKErrors` value. The signatures below are those in the Windows API reference of the partner-built Zoom plugin (anthropics/knowledge-work-plugins).

```cpp
class IZoomVideoSDKVideoSender {
public:
    virtual ZoomVideoSDKErrors sendVideoFrame(char* frameBuffer,
                                             int width, int height,
                                             int frameLength,
                                             int rotation) = 0;
    // Alternative with Y, U, V planes
    virtual ZoomVideoSDKErrors sendVideoFrame(char* yBuffer, char* uBuffer, char* vBuffer,
                                             int width, int height,
                                             int frameLength,
                                             int rotation) = 0;
};
```